`session_thread_id` on a `user.interrupt` event selects the one thread to interrupt in a Claude Managed Agents multiagent session (beta), where each agent runs in its own thread. In this Python SDK example, `thread_id` holds the ID of the subagent thread to stop:

```python
client.beta.sessions.events.send(
    session.id,
    events=[{"type": "user.interrupt", "session_thread_id": thread_id}],
)
```

Without the field, the same event reaches every non-archived thread in the session, including the primary one.